# Stored versions, the served version and pinning in the Plugins API

A Plugin owned by a Claude Enterprise organization can have several stored versions, and the one delivered to members is called the served version. The Update Plugin endpoint of the Plugins API, `POST /v1/organizations/plugins/{plugin_id}`, chooses which stored version fills that role. Rolling back to an earlier version is a typical use.

Two identifiers drive the call. The path carries `plugin_id`, the Plugin's ID, which begins with `plugin_`. The body carries `served_version_id`, a string beginning with `pluginver_`. A concrete version ID is needed, because the endpoint does not accept `latest`.

The effect depends on where the chosen version stands relative to the one being served:

- An earlier version rolls the Plugin back.
- A later version, stored but never served, starts being served.
- The version already served stays in place and becomes pinned, so members see no change.

None of the three creates a new version.

All three pin. Once the served version is pinned, further uploads through the Plugins API are still stored, but they no longer replace what members get. One exception applies: a version that comes from claude.ai might still change what is served. A pin also cannot currently be removed, neither through the API nor in claude.ai, so the first call to this endpoint has a lasting effect on how API uploads behave for that Plugin.

Only Claude Enterprise organizations have the Plugins API. Claude Platform (Claude Console) organizations cannot use it, and neither can organizations with HIPAA readiness enabled.